**rubric.md in the Prior Authorization Review skill**

rubric.md holds the decision policy for the Prior Authorization Review skill in anthropics/healthcare. The Intake & Assessment subskill tells Claude to read it first, follow the evaluation order it specifies, apply APPROVE, PEND or DENY as it defines them, and generate a recommendation with supporting rationale. Claude then displays a summary of each criterion's status with confidence percentage and evidence, the count of required criteria met, overall confidence, and the recommendation. According to the skill's README, default mode recommends only APPROVE or PEND, never DENY, and every recommendation is a draft that needs professional review.